Compliance API keys created at the parent organization have wide reach under Claude's centralized management, the arrangement in which a parent sits above a company's Claude Enterprise and eligible Claude Platform organizations. Such a key can read data in every organization under the parent. If the key has the delete scope, it can also delete that data.